# Planning review: a staging copy of a self-hosted Claude Managed Agents deployment

A team runs self-hosted Claude Managed Agents on Kubernetes with the Files API, a preview feature, turned on. Its file store, which holds the contents of each file, is an Amazon S3 bucket. The team proposes restoring last night's database backup into a staging server and reusing the production bucket. A reviewer raised four points.

**The shared bucket is dangerous.** A server running on a copy of the database can delete the files in the store. Only one deployment should have access to a given store, so staging must not be able to reach the production bucket.

**The backup is incomplete.** File contents are not part of a database backup, and the server doesn't encrypt them. Backing up and encrypting the store is the operator's job.

**A new bucket has its own requirements.** If staging gets a store, the bucket must be private and hold nothing else. The team's habit of attaching an archive rule to every bucket doesn't fit here, because the bucket must have no rules that delete, archive or lock objects. On AWS, it also has to be created in the same account as the server's identity.

**Access goes to the server's workload identity.** For S3, that identity needs permission to get, put, delete and list objects, and to abort multipart uploads. The equivalents on other clouds are the Storage Object User role on Google Cloud Storage and the Storage Blob Data Contributor role on Azure Blob Storage.

The revised plan gave staging a separate bucket and added a backup for the production one.